On Microsoft Foundry, a university's course-catalog assistant runs on an Azure-hosted deployment of Claude Opus 4.8. The developer wants Claude Opus 5.6 and also keeps an architecture note that says where prompts are handled.

The switch has two steps on Foundry. He creates a Claude Opus 5.6 deployment, then sends that deployment's name as the model ID in requests. If he calls the deployment `catalog-helper`, that name is what the app sends.

The architecture note needs an update. On Microsoft Foundry, Claude Opus 5.6 is hosted only on Anthropic. Because his current deployment is hosted on Azure, the move changes where prompts are processed. The same holds for Azure-hosted deployments of Claude Opus 5.5, Claude Opus 5, Claude Sonnet 5, Claude Sonnet 5.5, and Claude Sonnet 5.6.